The data retention exemption for Claude requests sent through a software vendor has no terms for the approved company to accept. After Anthropic approves an application made from the vendor's link, the company tells the vendor. The exemption takes effect once the vendor moves the company's requests, so the company should ask when that's done. It applies only if the vendor has Legacy zero data retention (Legacy ZDR) and has completed its own steps with Anthropic, and it doesn't cover Cyber Verification Program requests.